**A plugin that calls your own server**

Devon works at a freight-tracking startup. His team runs a remote MCP server that returns shipment status, and he has packaged a Claude plugin that references it. He assumes one submission covers everything.

For Anthropic's directory, he submits two things. In the developer portal at claude.ai/directory/manage, **Submit new** asks **What would you like to submit?** and offers two options. **Plugin bundle** submits the plugin from its GitHub repository. **MCP connector** submits one remote MCP server as its own connector listing. When a plugin references a remote MCP server that the developer built or runs, and that server hasn't been submitted yet, the developer submits it separately with **MCP connector**. Devon therefore files the plugin as a bundle and the shipment server as a connector.